The "Policy" tab in Organization settings > Plugins & skills is where an Owner of a Claude Enterprise organization switches on a feature that starts disabled once the organization has enabled HIPAA. Switching it on does not bring it under Anthropic's Business Associate Agreement (BAA), and the administrators who enable it carry the responsibility for their workforce meeting applicable legal obligations when using it. The feature, usable but outside BAA coverage, is Skills.